A startup founder has seen what Claude Code can do and asks how a team of two could get similar abilities inside their own product. The Claude Agent SDK is Anthropic's collection of tools that helps developers build agents on top of Claude Code, and it is built on the same harness that powers Claude Code. StackBlitz relied on this for Bolt, its tool for building applications in natural language. Dominic Elm, Founding Engineer at StackBlitz, said of his AI team: "We have a couple people, but it's probably still nowhere near the people that are working on Claude Code." Because the SDK shares Claude Code's harness, StackBlitz could inherit those capabilities for Bolt without having to match that engineering investment.